Anthropic's tips for invoking Claude Code subagents in conversation cover four habits. Scope tasks clearly: "Explore how payments work" beats "explore everything." Request parallelization explicitly when tasks are independent, with phrases like "these can run in parallel". Specify what should be returned, whether summaries, specific findings or recommendations. Ask for fresh context when unbiased analysis matters. Subagents are isolated Claude instances with their own context windows.